Approval came through last week, and the developer of a hotel group's internal shift-handover summarizer tells the team that all requests are now safeguarded. A colleague doubts it, since nobody has touched a workspace setting.

The colleague is right. With Enterprise Frontier Safeguards (EFS), a beta feature on Claude Platform on AWS, organization access and workspace activation are separate things. Getting access has one organization-wide effect to note: it turns on the Compliance API for the organization. It doesn't turn EFS on for any workspace. Each workspace runs without EFS until an Organization Admin turns it on in the Claude Console, after the bucket is connected. The hotel group's next step is to have that admin do so for a new workspace dedicated to the summarizer, because the Default Workspace can't use EFS.